Making room is the first step when a Claude Tag Bundle holds 200 or more plugins and needs another. The request that introduces the new plugin has to total 200 distinct IDs or fewer. Resending an oversized list as it is, or with entries dropped and none added, is accepted. When an addition comes in a list over the cap, the Claude Tag API, a beta available only to Claude Enterprise organizations, returns `400` with `plugin_limit_exceeded`.